**`CLAUDE.md` and `--append-system-prompt` in Claude Code**

`CLAUDE.md` files and the `--append-system-prompt` flag are the two ways to give Claude standing instructions in Claude Code. Standing instructions are directions that Claude should keep following, as opposed to a request typed once in a conversation. Claude Code has a system prompt of its own, but that prompt isn't published. Your own guidance goes into a `CLAUDE.md` file, or into the `--append-system-prompt` flag on the command line.